# Questions and answers: the Anthropic Terraform provider on Google Cloud

**How do I point the provider at Google Cloud?**
Set `platform = "google_cloud"` in the `provider "anthropic"` block. This selects Claude Models on Google Cloud (Anthropic managed). The same argument takes `"aws"` for Claude Platform on AWS and `"bedrock"` for Claude Managed Agents on Amazon Bedrock.

**Which arguments are mandatory?**
Three are, and this block shows all of them:

```hcl
provider "anthropic" {
  platform             = "google_cloud"
  google_cloud_project = "my-project-id"
  workspace_id         = "wrkspc_01AbCdEf23GhIj"
}
```

**Must I create a workspace first?**
No. The Default Workspace is a valid choice, although its ID still has to appear in `workspace_id`. If you want another workspace, create it in the Claude Console or with the `anthropic_workspace` resource.

**Can `anthropic_workspace` sit in the configuration that uses the new workspace?**
Put it in a separate configuration. The configuration that works inside the new workspace then names that workspace's ID in its own provider block.

**Where does the credential come from?**
The provider authenticates with Application Default Credentials. The account that those credentials represent must hold an IAM role on the project in `google_cloud_project`.

**When does that account need `roles/claude.admin`?**
It needs that role for resources that act on the whole organization. `anthropic_workspace` and `anthropic_external_key` are two such resources. The account that applies the workspace-creating configuration described above therefore needs `roles/claude.admin`.